A shipping support bot's stored conversation hit its size cutoff and came back with a summary. The developer needs the exact request that carries the customer onward.

For a message thread using threshold compaction (beta), the summary arrives in a `compaction` block, and the app opens a new thread with it. The create request includes `system`, `tools` if the thread has them, the edit with `pause_after_compaction` still `true`, and the same headers, `message-threads-2026-08-12` and `compact-2026-01-12`. Its first message is an `assistant` message holding only the block. Earlier messages and the response's other blocks stay out.

```json
{
  "model": "claude-opus-5-6",
  "max_tokens": 16000,
  "system": "You are a support agent for Acme. Keep replies short.",
  "thread": { "type": "create" },
  "context_management": {
    "edits": [{ "type": "compact_20260112", "pause_after_compaction": true }]
  },
  "messages": [
    {
      "role": "assistant",
      "content": [{ "type": "compaction", "content": "[summary text]" }]
    }
  ]
}
```

This works on the Claude API, Claude Platform on AWS, and Claude in Microsoft Foundry.